**Whether to expect updates to Anthropic's commerce agent code**

Developers building on Anthropic's sample shopping and merchant agents should expect neither ongoing maintenance nor the chance to contribute changes, because the code is published as a reference implementation. Its terms are those of the Apache License 2.0, and Anthropic PBC holds the 2026 copyright. The project in question is Claude Commerce Agents, found on GitHub at `anthropics/commerce-agents`.